**A caller in two mapped groups: which role applies?**

Someone whose token contains one group mapped to `developer` and another mapped to `admin` becomes `admin` on a self-hosted Claude Managed Agents server, since the highest matching role wins. That mapping of groups to `admin`, `developer`, or `user` is the `roles` field of the `auth.issuers` entry. Two neighboring fields concern the token's other claims. The permitted values of `aud`, such as `api://cma-server`, go in `audiences`, and the value of `iss` must be exactly what `issuer_url` contains.